Services at an airport-parking company are written in several languages, and a style guide now asks each one to state its Google Cloud project and Anthropic workspace in code. The guide's author needs the right spelling for every SDK.

The beta SDK client for Claude Models on Google Cloud (Anthropic managed) accepts both values at creation, where they override environment variables. Python uses the base names:

```python
from anthropic import AnthropicGoogleCloud

client = AnthropicGoogleCloud(
    project="my-project-id",
    workspace_id="wrkspc_01AbCdEf23GhIj",
)
```

Other languages vary:

| Language | Project | Workspace |
| :--- | :--- | :--- |
| TypeScript, PHP | `project` | `workspaceId` |
| Go | `Project` | `WorkspaceID` |
| Java | `.project()` | `.workspaceId()` |
| Rust | `.project()` | `.workspace_id()` |
| C# | `GoogleCloudClientOptions.Project` | `GoogleCloudClientOptions.WorkspaceId` |

The workspace ID is found in the Claude Console under **Settings > Workspaces**.